Nothing in the code changed, yet a museum network's status page stopped showing its Claude add-ons overnight, and the logs show `400` on `GET /v1/organizations/plugins`. The developer checks the key and finds one scope on it: `read:compliance_org_data`.

That scope reads the Plugins API only while the Compliance API is on. With the Compliance API off, a `GET` returns `400` when the key has `read:compliance_org_data` and holds neither `read:plugins` nor `read:org_audit`. A key for the organization with `read:plugins`, created by the primary owner in claude.ai, avoids this `400`.

The status code is different for a key that has no organization of its own. While the Compliance API is off, such a key receives `404` on every request, so that symptom points to the same setting. All of this applies to Claude Enterprise organizations without HIPAA readiness enabled; Claude Console organizations do not have this API.